`ccr_role_channel_assignment_updated` is the Claude Compliance API activity type emitted when an org owner or admin sets or replaces the list of Slack channels that holders of an RBAC role may configure through the delegated Claude-in-Slack channel-manage surface. `ccr_role_channel_assignment_deleted` is emitted when an owner or admin removes the role's channel assignment, and the role then reverts to granting zero channels. Both types are returned by GET `/v1/compliance/activities`.